**`web_search_20260209` and dynamic filtering**

`web_search_20260209` is a version of the web search tool in the Messages API, selected through the `type` field of the tool's entry in `tools`. This version and later ones use dynamic filtering by default on Claude 4.6 and later models. Dynamic filtering means that Claude runs code over the search results so that only relevant content enters the context window. The default depends on both conditions together: the model generation and the tool version.

```json
{"type": "web_search_20260209", "name": "web_search"}
```